Because his employer consolidated its spending with one cloud vendor, the developer of an energy utility's outage-summary agent is repointing its model traffic and updating the runbook line that says whose terms govern prompts and replies.

On self-hosted Claude Managed Agents, that line depends on the inference provider, the service that answers the server's model calls. For Amazon Bedrock or Claude Models on Google Cloud (Google managed), the organization's agreement with that cloud provider applies, including its data retention terms.

If he instead sends calls through a model gateway, the terms depend on the provider that the gateway passes the calls to, so he has to find out where it forwards them. Moving providers doesn't remove a model's own data retention requirement: some models have one, and it applies wherever those models are offered.